**Q: A teammate told me the Zoom Video SDK comes in around 75 MB whether you're on iPhone or Android. Have I got that right?**

That matches the figure in the SDK Size Optimization guide, part of the Zoom plugin in Anthropic's knowledge-work-plugins GitHub repository. The guide lists the Zoom Video SDK at about 75 MB, with a single entry covering both iOS and Android. Keep it distinct from the Zoom Meeting SDK, which the same guide lists separately and by configuration: about 107 MB for a universal iOS build, and on Android about 97-108 MB for `arm64-v8a` plus `armeabi-v7a`, about 71 MB for `arm64-v8a` only, and about 47 MB for `armeabi-v7a` only.